Ben, a startup founder, has deleted the same unwanted skill folder from his laptop three times, and it keeps returning in Claude Code.

The skill is synced from his claude.ai account. As long as it stays enabled there, the next sync downloads its files again, so deleting them by hand doesn't last. The removal has to happen on the account:

1. Turn the skill off for the claude.ai account, in the same place where it was enabled.
2. Restart Claude Code in the terminal.
3. Run `/skills` and check that the skill is gone. Synced skills are listed under `claude.ai sync`.
4. If it is still listed, wait 10 minutes and restart again.

Some of Anthropic's skills, such as `pdf` and `xlsx`, always sync. For the rest, the on or off choice in the claude.ai skills settings decides whether they sync.